An engineering lead building an assistant for a logistics firm cannot decide whether every step should go to her most capable model, given the cost and the wait. Qonto, the business banking and bookkeeping company, faced that choice with its AI agents and routed by complexity. According to Anthropic's case study, Qonto sent each step of the agents' work to the right model after weighing latency, performance and cost. The agents' complex missions ran on Claude Opus 4.5 and Sonnet, while simpler steps went to smaller models, including Haiku. The assignments were not fixed. Every new model release triggered fresh evals, meaning tests of how models handle each job, so that each use case stayed on the best model. Access to Claude ran through Amazon Bedrock.